The address a dental-supplies wholesaler uses for its order-lookup server ends in `/mcp`, and a developer wants Claude to reach that server from inside the company network. She isn't sure how much of the address to enter, or how many other settings she must fill in first.

In the Claude Enterprise MCP tunnel stack, the `mcp-proxy` component learns about servers from `routes`. That field has no default and is the only one that must be set. Each entry pairs a route name with an address written as `scheme://host:port`. A path isn't allowed, so `/mcp` stays out. Because this address uses `https://`, the proxy also needs `upstream.tls.include_system_cas: true` or `upstream.tls.ca_file`.

```yaml
routes:
  orders: https://orders.internal:8443
upstream:
  tls:
    include_system_cas: true
```

The lines belong in `config/mcp-proxy.yaml` on Docker Compose, or under `gateway.config` in `values.yaml` on Helm.